**Q: Some `thinking` blocks from Claude Mythos 5.2 are empty. Safe to strip them before saving the transcript? We'll be replaying these later under our second account.**

Leave them in. With Claude Mythos 5.2, every `thinking` block should go back to the Messages API unchanged on each turn, and that includes the empty ones.

The second account is a separate concern. The API drops Claude Mythos 5.2 thinking blocks that a different account produced, so a replay through an unrelated account loses them. Send each stored conversation through the account that originally produced it, or through an account linked to that one. If your second account is linked to the first, it qualifies; otherwise, use the original account for the replay.